**Why a review item can be read in Anthropic's Compliance API**

When a review item is readable because Anthropic flagged it for your organization to review, Anthropic's beta Compliance review API expresses that reason as an object with this field:

```
type: "safeguards_review"
```

That object is named `BetaComplianceReviewSafeguardsReason`. No other variant is listed alongside it in the type that explains why an item is readable, and that type is `BetaComplianceReviewReadReason`.